**cognee-recall**

`cognee-recall` belongs to the Cognee Memory plugin for Claude Code and retrieves relevant context by searching Cognee memory. Two stores are in scope: the permanent knowledge graph, and the code graph of a repository that has been indexed. Results can be narrowed by data category, with user, project and agent as the available categories.